**`allow_any_value` is `false` and your code isn't listed**

With `allow_any_value` set to `false`, a Claude Enterprise project tag key lets claude.ai projects take only the values on its list, so an unlisted code has to be added first. Choose its wording knowing that all members of the organization can read tag key names and values; sensitive information doesn't belong there. The beta Admin API addresses the tag key by its `tkey_` ID, and the Python SDK call is `values.create`.

```python
client = anthropic.Anthropic()

client.beta.organization.apps.project_tag_keys.values.create(
    "tkey_011CApj74oBi3YEPAowfXi4W",
    value="CC-2075",
)
```